A GitHub Actions job or an IRSA workload can get AWS credentials through web identity, using `AWS_ROLE_ARN` and `AWS_WEB_IDENTITY_TOKEN_FILE`. ECS supplies container credentials, and EC2 has the instance metadata service (IMDS). Other options are `~/.aws/config` (with SSO and `credential_process`), `~/.aws/credentials`, and the environment variables `AWS_ACCESS_KEY_ID`, `AWS_SECRET_ACCESS_KEY` and `AWS_SESSION_TOKEN`. All of these belong to the AWS default credential provider chain. When signing Claude Platform on AWS requests with Signature Version 4 (SigV4), pick a configuration method that your SDK supports.